**Which companies does Anthropic's enterprise AI guide cite as Claude users?**

Chapter 06 of Anthropic's Enterprise AI Transformation Guide, "Your AI transformation starts today," names five enterprises as already transforming their operations with Claude: IG Group, Novo Nordisk, Cox Automotive, Palo Alto Networks and Salesforce. They are given as examples, in an invitation for other enterprises to join them. The guide follows the names with ways to start, which include contacting Anthropic's Sales team, accessing Claude through the API, the web interface or Claude for Work to begin piloting, and exploring Claude Code to accelerate engineering workflows.